When a mechanic flips the language switch in a garage's diagnostic app, the app inserts a mid-conversation note telling Claude to answer in Spanish. An hour later the history is summarized, and the note no longer has any force.

The cause is how on-demand compaction (Claude API beta, header `compact-2026-09-04`, select models) treats `role: "system"` messages. Any that fall within the summarized range get summarized with everything else, and their text instructions cease to apply once the `compaction` block has replaced them.

To restore the rule, repeat it in a new system message placed directly after the next new `user` turn. With the block first in `messages`, the entries that follow it are:

```json
[
  {"role": "user", "content": "The idle is still rough."},
  {"role": "system", "content": "Answer in Spanish."}
]
```

Keep that system message in the history for all later requests.